Outbound traffic at a shipping port's operations office passes through a strict firewall and an inspecting gateway. A developer connecting Claude to the berth-planning tools finds that the link never comes up and suspects the network, without knowing which device to blame.

The MCP tunnel client in Claude Enterprise narrows it down through its `doctor` command, shown here for Docker Compose:

```bash
docker compose exec tunnel-client /tunnel-client doctor --config /etc/tunnel-client/config.yaml
```

A failure on DNS or TCP calls for comparing the firewall rules with the outbound connections that the tunnel stack makes. A failure on TLS splits two ways. When a forward proxy intercepts TLS, as the port's gateway may, the developer applies the fix for the error `certificate signed by unknown authority`. When nothing intercepts TLS, the firewall is the thing to check. A research preview tunnel must be on release 3.0.0 or later for this guidance.